`CREATE DATABASE ... OWNER` is the statement that a database administrator runs, connected to the `postgres` database, before test-loading a self-hosted Claude Managed Agents backup on Kubernetes:

```sql
CREATE DATABASE <database>_restored OWNER <role>;
```

Take `<database>` and `<role>` from your connection string, which names both. Look for it under `migrate.database.url` in the server values file, and use `database.url` only when `migrate.database.url` isn't set. The new database receives the backup, and no server should be started on it.